**We're dropping an added Docker Compose host from our Claude Enterprise MCP tunnel. Is there CA-moving work, and what would it involve?**

Not in your case. Moving the certificate authority (CA) is required only when you remove the first host (the one you set up first) and keep added hosts that use its certificate. If that day comes, promote one added host to first host:

1. Copy everything in the first host's `data/` directory to it, except `connect-token`, keeping the same owner and mode.
2. Delete any transfer copy, but keep your backup of `data/`.
3. Move the daily renewal to that host.
4. Create both containers again there.

Before deleting `data/` on the old first host, check that the CA is on the new one.